**I've retyped the repo name three times and Claude Tag still won't take it. The code is `repository_not_available`. Where else should I be looking?**

Look at access as well as spelling. This `400` from the Claude Tag API, a beta for Claude Enterprise organizations only, means that an entry you added names nothing that Claude's GitHub App reaches in a GitHub organization connected in claude.ai.

Start with `error.details.repositories` in the response, which lists each entry that failed. Then check every one of those entries in two places:

1. The GitHub organization's connection in claude.ai.
2. The installation of Claude's GitHub App.

Checking only one of the two leaves the job half done, because the error concerns both what the App reaches and which GitHub organization is connected.